**MCP tool search through an LLM gateway**

MCP tool search in Claude Code depends on three parts of the request reaching the upstream: the `defer_loading` fields on tools, the `tool_reference` blocks, and the `anthropic-beta` value that goes with them. Claude Code expects an LLM gateway to forward all of them together for tool search to function. Without tool search, Claude Code loads the developer's MCP tools upfront instead.